The date suffix on a Claude API web tool type tells whether it supports code-based filtering of search results, known as dynamic filtering and offered for Claude 4.6 and later models. A suffix of `_20260209` or anything newer means the feature is built in, so the first versions that have it are `web_search_20260209` and `web_fetch_20260209`. An application that wants web search without that filtering step can still choose the earlier version, `web_search_20250305`.